An administrator holding an `.mcpb` or `.dxt` file that a Claude Team or Enterprise organization should receive knows the upload worked when the message **Extension uploaded.** appears. Getting there begins at **Organization settings > Connectors** (**Organization settings > Plugins > Connectors** also works). The file picker is reached in one of two ways. The fallback is the sequence **Add**, **Custom**, **Desktop**. When the **Allowed extensions** row shows a choice next to **Add desktop extensions**, that is the one to use, and it is labeled **Upload desktop extension**.